**When the organization of a PDF matters as much as its words**

A task involving a PDF may depend on how the document is arranged and formatted, which simple text extraction does not address. Sending the file to Claude in a Claude API request covers that need, because structure and formatting are among the things Claude understands when reading a PDF. The file goes in a content block of type `"document"`, and the feature at work is the Claude API's PDF support.